**Q: How do I make a Claude Managed Agents agent stop and ask before using one particular tool, and what does my client do when it stops?**

Set the toolset-wide policy in `default_config.permission_policy` and override it per tool in `configs[].permission_policy`. For example, you can allow everything but put `always_ask` on `bash`.

When a gated call comes up, an `agent.tool_use` or `agent.mcp_tool_use` event is followed by `session.status_idle` with `requires_action`. The waiting ids are in `stop_reason.event_ids`. Your client sends one `user.tool_confirmation` per id with `result:"allow"|"deny"`, and it can add an optional `deny_message`. The same flow applies when a call under the server-evaluated `auto` policy comes back undetermined.